The retry rule for some create methods in the Anthropic Go SDK, `client.Beta.Agents.New()` among them, is narrower than the rule for most methods. It allows another attempt in two cases only. The first is a 429 Too Many Requests response from the Claude API. The second is a failure to connect, where the SDK never sends the request. What the two have in common is that the API hasn't processed the request, so trying again can't produce a second resource.